**Q: I remember Zapier's AI adoption being close to 90%, and I think that was company-wide rather than just the engineers. Am I remembering correctly?**

You are. According to Anthropic's January 21, 2026 article, "Eight trends defining how software gets built in 2026," Zapier achieved 89% AI adoption across its entire organization. The article also reported that Zapier had 800+ agents deployed internally. Anthropic listed Zapier, together with Rakuten and TELUS, among the organizations putting the patterns it described into practice. The same article named extending agentic coding beyond engineering teams as one of four areas that organizations planning their 2026 priorities should attend to immediately.